`/v1/environments` is one of three Claude Managed Agents (beta) endpoints that share a data handling status; `/v1/sessions` and `/v1/agents` are the other two. An environment is the sandbox configuration where an agent runs, and a session is started by referencing an agent and an environment. Calls to any of the three are not eligible for HIPAA. They are also not eligible for zero data retention (ZDR), except for self-hosted Managed Agents under Legacy ZDR.